Suppose a read-only reviewer subagent in Claude Code should do its review itself and never start subagents of its own with the Agent tool. Since Claude Code lets subagents spawn nested ones by default, the reviewer's definition has to take that tool away. Two routes work: write its `tools` list without `Agent`, or name `Agent` in `disallowedTools`.